**Q: I changed some code in the computer-use-demo folder of Anthropic's claude-quickstarts repo, and pytest, ruff and pyright all pass. That counts as verified, right?**

Not by the standard of the demo's own `verify` skill, found at `computer-use-demo/.claude/skills/verify/SKILL.md`. That skill treats `pytest`, `ruff` and `pyright` as CI's job and says they are "not evidence" that a change works. The surface it cares about is the Streamlit app running inside the container. It tells Claude to verify changes end-to-end: build the Docker image from the computer-use-demo directory, run the container, and drive the Streamlit UI headlessly with Playwright, the browser automation library.